**`user.tool_confirmation` goes first for custom tools that need approval**

`user.tool_confirmation` has one ordering constraint in a Claude Managed Agents (beta) session with async tools. When a custom tool call needs confirmation, this event must be sent ahead of that call's `user.custom_tool_result`; a result sent first gets a 400 error. No other ordering rule applies to answers. A client may send results and confirmations in whatever sequence suits it, and may do so while the session's status is still `running`.